**Two causes of a paused run, two ways back**

Workflow runs in a Claude Managed Agents (beta) session can be paused by the spending cap or by an interrupt, and the cause decides how they restart. Changing or removing the budget revives only the first kind. A run of the second kind keeps waiting, with no `workflow_run.status_running` event, even if the `user.interrupt` was sent while the session was already at its cap. Recovering it takes two steps: the budget is changed or removed, and afterward the agent is asked to continue its runs through a `user.message`.